Writing `@path` in an `ant` command tells the CLI to inline a file. `ant` is the command-line tool for the Claude API, and in this notation `path` stands for the location of the file. The CLI takes the file's contents and places them in a string field of the request, so the text does not have to be copied into the command.